Seat upgrades, role upgrades, limit increases, join-org requests and end-user invites are admin requests that an organization member can create. The Claude Compliance API records the creation of such a request in its activity feed, which is read with `GET /v1/compliance/activities`. The record includes a string field called `request_type`, and its activity type is `admin_request_created`. The approval or dismissal of a member's request has a separate type, `admin_request_resolved`.